The growth-pulse skill in Anthropic's Small Business plugin draws on several tools. HubSpot supplies deals by stage, new contacts, lead source, win rate, cycle time and stalled deals. PayPal, Stripe and Square give revenue trend, transaction counts and refunds. Shopify gives orders, SKU-level revenue and repeat purchase rate, and QuickBooks gives realized revenue, "the number the books agree with." Mailchimp provides campaign, e-commerce and audience-growth analytics, with revenue attribution on campaigns. Gmail or Microsoft 365 shows inbound inquiry volume and response times, and web research collects public reviews.